**How do `!=` rules and "does this header exist" rules in Claude Tag bundles react when the Agent Proxy redacts that field?**

They react differently. Once the self-hosted Agent Proxy redacts a header or query parameter, Anthropic's check receives `redacted-by-agent-proxy` where the real value was. A bundle rule that uses `!=`, or any other negated test, then matches every request carrying the redacted header or parameter, whatever its real value is. A presence check is unaffected: a rule that tests only whether the header or parameter exists works as it did before. Avoid redacting values that your rules compare, negated comparisons included.